**Choosing a PKCE challenge method for an MCP client**

A developer building a Model Context Protocol (MCP) client has to implement PKCE, which guards authorization codes with a secret verifier and a matching challenge, and that means selecting a code challenge method. Version 2026-07-28 of the MCP specification settles the choice, following OAuth 2.1 Section 4.1.1. Provided the client is technically capable of using it, one method is mandatory at the MUST level, and its identifier is `S256`.